An organization's default workspace gets no special treatment in Claude API response headers. If a request's credential resolves to that default workspace, the response still states the workspace ID, in a form such as `wrkspc_01AbCdEfGhJkLmNpQrStUvWx`. Logging code that records the workspace of each call can read the same place for default and non-default workspaces alike. That place is the `anthropic-workspace-id` response header.